A setup runbook for Claude Managed Agents webhooks has to include manual Console steps, since an API for managing endpoints does not exist yet. Someone registers the HTTPS endpoint by hand, and someone returns later if the signing secret needs to be rotated. The person doing either job goes to the same place: open the Console, choose Manage, then choose Webhooks.